HIPAA compliance activation in Claude Enterprise is the step that brings Claude Enterprise features under Anthropic's Business Associate Agreement (BAA). The organization's Primary Owner performs it in the HIPAA-ready Claude Enterprise organization settings, under "Data and privacy", and must also accept Anthropic's BAA. The Primary Owner can accept the BAA directly while activating HIPAA compliance. A standard Claude Enterprise plan does not include BAA coverage until a Primary Owner takes this action.